**Q: Experienced dev, first MCP server. Is there a quick rule for sorting features into tools, resources and prompts?**

Ask who needs to control each piece of functionality. The three primitives of a Model Context Protocol (MCP) server each serve a different part of the application stack:

- **Extending Claude's capabilities:** use tools, which serve the model.
- **Getting data into your app's UI:** use resources, which serve the app.
- **Offering users predefined workflows:** use prompts, which serve the users.

Go through your feature list one item at a time. Code execution that Claude invokes is a tool, the options for an autocomplete field come from a resource, and a workflow behind a slash command is a prompt. Treat these as high-level guidelines and apply them to your specific use case.